Trying several versions of a prompt can be necessary when speeding up a Claude API application. One draft may be brief and fast but leave Claude unsure of the intent, while another may be clear and yield strong output at a higher token cost. Comparing such drafts is how a developer settles the three-way trade-off in latency tuning, which sets prompt clarity, output quality and token count against one another.